Only one team has ever used the AWS account behind a tide-forecast app for surfers, yet the storage test says another organization is involved. The developer's instinct is to reopen the half-finished setup and tweak it.

This is **Test setup** for Amazon S3 customer-owned storage in Enterprise Frontier Safeguards (EFS), in beta, failing on the check that begins "Another organization's External Storage". When no other Anthropic organization has used the AWS account, or when the check still fails after confirming the dialog's file and retesting, the fix is a new bucket name with a key and roles of its own.

She starts from **Connect storage** in the Claude Console. **Finish setup** won't work for this, because it keeps the AWS account and bucket name she entered. If the new bucket fails the same way, she tells her Anthropic account team.